# Hooks and mods in Claude Code 2.1.335: timing, events and location

Claude Code runs hooks when particular events occur, and mods are extensions that register hooks by calling `on()`. The release of December 3, 2026 (version 2.1.335) changed when hooks can be registered, what events report, and where hooks can reach.

Registration became conditional. A mod gained the ability to call `on()` inside its own `session.start` hook, so the set of hooks it registers can depend on the result of a fetch or an MCP call.

Two events came to describe how work ends. The `session.stop` mod event received the fields `source` and `via`, which say who sent the Stop and how it arrived. A new hook event named `Interrupt` was added as well. It fires when a turn is interrupted, and it says whether a person, another session or the system stopped the turn.

The time window for one kind of file was restated. The Read tool produces page images for PDFs, and after 2.1.335 a hook or script should read those images while the call, and the `PostToolUse` hooks that the call waits for, are running. Reading them later is what the change rules out.

Location matters in cloud sessions. The release let cloud sessions load the plugins and mods stored in a repository's `.claude/skills` folder. In that setting a hook that reaches out of its plugin's folder with `../` fails, and the failure can block shell commands, so a plugin meant for cloud sessions should keep its hook paths inside its own folder.